Crews at a roofing company ask a dispatch bot about the weather before loading the truck. A city is always needed, while the temperature scale matters only to some crews and should be limited to two choices. In the Claude Messages API, this is expressed in a client tool definition, the JSON that describes a function the application runs on Claude's request:

```json
{
  "name": "get_weather",
  "description": "Get the current weather in a given location",
  "input_schema": {
    "type": "object",
    "properties": {
      "location": {
        "type": "string",
        "description": "The city and state, e.g. San Francisco, CA"
      },
      "unit": {
        "type": "string",
        "enum": ["celsius", "fahrenheit"],
        "description": "The unit of temperature, either 'celsius' or 'fahrenheit'"
      }
    },
    "required": ["location"]
  }
}
```

Each property under `input_schema` has a `description` of its own, separate from the tool's. The `required` array lists the mandatory parameters. It holds only `location`, which leaves `unit` optional, and the `enum` names the two values for `unit`. The whole object goes into the request's top-level `tools` parameter.